Killing the process is the last resort when a Model Context Protocol (MCP) client is finished with a server it launched as a subprocess. Force applies only after a reasonable time has passed without an exit. Before that, the client closes the child's input stream and gives the server the chance to quit. That order of close, wait, then terminate is the shutdown procedure that specification version 2026-07-28 recommends (SHOULD) for the stdio transport.